**Preparing the working directory for a self-hosted Managed Agents webhook handler**

*I'm new to this. My Python handler sets `workdir="/workspace"`, like Anthropic's sample. Do I need to set anything up on the server first?*

You do. Anthropic's webhook handler samples for self-hosted Claude Managed Agents workers (beta) use `/workspace` as the working directory. Create it on the handler host before starting the handler, and give write access to the user that the handler runs as. The path is passed when the worker is built:

```python
client.beta.environments.work.worker(workdir="/workspace")
```

On macOS, `mkdir` can't create `/workspace`, since the root volume is read-only. Create `~/workspace` there, and pass the full path printed by `echo ~/workspace`, because the SDK doesn't expand `~`.